The client-report skill in Anthropic's anthropics/financial-services repository opens with Step 1, Report Parameters, which sets five things. These are the client name and household; the reporting period (quarter, year to date (YTD), annual or a custom range); the accounts (all accounts or a specific one); the benchmark (S&P 500, a 60/40 blend, or a custom benchmark matching the IPS, the investment policy statement); and firm branding, meaning logo, colors and disclaimers.